# Worked example: extending the road trip planner

Suppose a developer wants to add three things to the road trip planner, the Next.js and Claude Managed Agents quickstart in anthropics/claude-quickstarts: a memory store, a route that reads the current session, and on-screen display of one more event type. The project's CLAUDE.md prescribes where each change goes.

**The new resource.** A resource is one file in `agents/`, `environments/`, `vaults/` or `memory_stores/`. The apply line in `agents/setup.sh` lists three directories:

```bash
ant apply --yes agents environments vaults
```

A file in `memory_stores/` means adding that directory to the line:

```bash
ant apply --yes agents environments vaults memory_stores
```

Two more edits finish the job: one getter in `src/lib/resources.ts` and one `archive` line in `agents/teardown.sh`.

**The new route.** The developer places it under `/api/`. That keeps it behind `src/proxy.ts`, which gates every `/api/*` route by requiring that `Host` be loopback or in `ALLOWED_HOSTS` and that `Origin` match `Host`. The placement matters because these routes spend the server's credentials with no login. Since the route takes the session cookie, its first API call is `ownedSession()` from `src/lib/client.ts`, and a null result means the route refuses. The cookie comes from the browser, while the server's credentials can see every session in the workspace.

**The new event type.** Rendering code goes into the fold in `src/lib/transcript.ts`. Both the first paint of history and live streaming pass through that one fold, so the developer does not write a second mapping for the live case.